The PlanetScale connector for Claude, listed in the Claude marketplace, gives access to five kinds of things in a user's PlanetScale account: organizations, databases, branches, schema, and Insights data. Its listing phrases this as "Access to your PlanetScale organizations, databases, branches, schema, and Insights data." That access is described as authenticated, and it applies to the user's Postgres and MySQL databases.